**I figured the token limit only cut off Claude's text replies and tool arguments always finished. True?**

It isn't. A streamed response from the Claude Messages API can hit `max_tokens` midway through a tool parameter, which leaves the accumulated input cut short. Picture a `make_file` tool whose `lines_of_text` array ends halfway through a line of a long poem. With fine-grained tool streaming (`eager_input_streaming` set to `true`), those unfinished fragments reach you as they're written, without validation.

Read the response's stop reason, the value that says why generation ended. When it is `max_tokens`, treat the tool input as possibly incomplete and pick one of two paths: send the request again with a higher `max_tokens`, or repair the partial input that you received. Keep the JSON parse guarded in either case.